`/phone/sms_campaigns/{smsCampaignId}/phone_numbers/opt_status` is the Zoom Phone API path for the opt statuses of phone numbers assigned to an SMS campaign. The Phone reference in the partner-built Zoom plugin (anthropics/knowledge-work-plugins) gives it two methods under the SMS Campaign tag. A `GET` request lists those opt statuses, and a `PATCH` request updates them.

```
GET   /phone/sms_campaigns/{smsCampaignId}/phone_numbers/opt_status   getNumberCampaignOptStatus
PATCH /phone/sms_campaigns/{smsCampaignId}/phone_numbers/opt_status   updateNumberCampaignOptStatus
```